The namespace and the server image are the exceptions when you convert a self-hosted Claude Managed Agents command to earlier Kubernetes names: they remain `cma-server` and `cma-server-image` regardless of the setting. The workloads do differ. Write `cma-onprem` for the server's Deployment and Service (documented as `cma-server`), `cma-onprem-migrate` for the migration Job (`cma-server-migrate`), and `cma-onprem-environment-<name>` for an environment's Job (`cma-server-environment-<name>`). These substitutions apply to installs that started at 0.15.0 or earlier with `earlierNames: true` in the server values file.